A long file write in Claude Code can appear frozen if tool inputs are not streamed as Claude produces them. On the Anthropic API, v2.1.361 and later stream them by default; on Amazon Bedrock and Google Cloud's Agent Platform, the default is on for some models only. Sessions whose `ANTHROPIC_*BASE_URL` variable targets a gateway or proxy have it off by default. The environment variable behind this behavior is `CLAUDE_CODE_ENABLE_FINE_GRAINED_TOOL_STREAMING`, and setting it to `0` opts out of streaming.